Verified contact properties, tags, purchase behavior and campaign engagement are the four bases on which contacts can be grouped into a reusable Poptin segment with the Email Campaigns - Automations.app plugin for Claude. A user might need a segment made for the first time or an existing one changed, and both cases fall to the same skill in the plugin, `build-poptin-email-segment`.